The chart-type guide in Task 4 of the initiating-coverage skill, in the `anthropics/financial-services` repository, matches chart forms to kinds of data. Line charts are for time-series trends such as revenue, margins and stock price. Stacked area charts are for revenue by product and market size composition. Stacked bar charts are for revenue by geography and quarterly breakdowns. Heatmaps are for DCF sensitivity and correlation matrices.